**Q: Why would the privacy-legal triage skill care where I'm sending its output?**

Because the destination can affect legal privilege. The use-case-triage skill in the privacy-legal plugin (Anthropic's anthropics/claude-for-legal repository) tells Claude to run a destination check before producing output. If the user has named a destination, such as a channel, a distribution list, a counterparty or "everyone", Claude is to ask whether it is inside the privilege circle, meaning the group that can receive the material without losing the protection. According to the skill, public channels, company-wide lists, a counterparty or opposing counsel, vendors, and clients (for work product) waive the protection.